A lawn-care company's pricing function needs lot size, terrain and visit frequency, but customers open the chat with only "Can I get a price?" Anthropic's customer support agent guide handles the same gap with a sample conversation that gathers a tool's inputs first. In its Python car insurance example on Claude Opus 5.6, the sample assistant asks:

```text
1. What is the make and model of your vehicle?
2. What year was it manufactured?
3. Approximately how many miles have you driven?
4. What is the age of the primary driver?
```

It then says it will use the quoting tool. The four questions cover all five required inputs of the `get_quote` tool:

```python
"required": ["make", "model", "year", "mileage", "driver_age"],
```

The tool definition calculates nothing; it signals the application to run the tool with the arguments Claude specifies. The lawn-care developer writes a sample whose questions mirror the pricing tool's `required` list.